**One edit, two losses: thinking blocks and the prompt cache**

An agent on Claude Fable 5.1 that sees both invalidated thinking blocks and lost prompt cache hits may have one cause behind both: something earlier in the request changed. Look for code that swaps older turns for a summary where they stood, rewrites the system prompt partway through a session, or adds a reminder on one turn and strips it out on the next. The cache is invalid from the altered position forward. The same changes fail the Claude API's prefix check, which requires all content ahead of a thinking block to stay the same.